Missing search results and failed page fetches can share one cause in a Claude Managed Agents environment with `limited` networking. Say only `docs.example.com` is allowed. A search leaves out anything found on `blog.example.com`, and an attempt to fetch a `blog.example.com` URL hands the agent an error result. Omission is how `web_search` treats such a host, the error result is how `web_fetch` treats it, and both follow from the host not matching `allowed_hosts`.